**Q: How does a contact log help a clinic supervisor?**

According to the /client-comms-log skill in Anthropic's legal-clinic plugin (repository anthropics/claude-for-legal), a client communications log provides what it calls supervision visibility. The log makes patterns visible that individual students might not flag on their own. The skill's example is specific: "Five unreturned voicemails over six weeks is a pattern." Because each contact is entered with a date, a direction and a medium, a supervising professor reading the case's record can see such a run of entries together. Supervision visibility is one of four reasons the skill gives for the log, along with malpractice defense, continuity at handoff and file retention.